# Three ways a tool adds to the cost of a Claude API request

A tool can raise the price of a Claude API request through its definition, through the content that it returns, or through a usage fee of its own.

**Definitions.** Declaring a tool sends extra input tokens. The text editor tool shows that the amount can depend on the model: `text_editor_20250728` needs 974 additional input tokens on Claude 4.7 and later models and Claude Mythos Preview, but 745 on Claude 4.6 and earlier models. Beyond that overhead, the text editor is priced like other tools, at the standard input and output token rates of the model in use.

**Returned content.** Whatever a tool hands back to Claude consumes tokens. A screenshot or zoom image in a computer use or browser use tool result is billed as image input, on top of the toolset's definition overhead. Execution results from computer use also count, as does the text that browser use returns: accessibility trees, page text, and console or network entries. Web search results are input tokens too, and they are counted while Claude keeps searching within one turn and again in later turns of the conversation.

**Usage fees.** Server-side tools can carry a charge that is separate from tokens, though not every one of them does. On the Claude API, web search costs $10 USD per 1,000 searches in addition to the standard token cost of the search-generated content. Web fetch has no such fee. Its only cost is the standard token price of the fetched content that becomes part of the conversation context.

One request can involve all three kinds. A request that declares the text editor and runs a web search pays for the definition, the search results and the search itself.